A market-research startup had set its report-writing agent to a high level of effort. After the developer switched the agent to another model, the setting was gone, though earlier updates to the model settings had never disturbed it.

In Claude Managed Agents, `effort` is a level (`low`, `medium`, `high`, `xhigh`, `max`) stored inside the agent's `model` object. When an update to `POST /v1/agents/{id}` supplies `model`, the object is replaced, with `effort` as the sole exception. If the model `id` is unchanged, omitting `effort` keeps the stored level. If the `id` changes, an omitted `effort` resets to the new model's default.

When moving from `claude-opus-5-5` to `claude-opus-5-6`, the developer states the level in the same update:

```json
{
  "model": {"id": "claude-opus-5-6", "effort": "high"}
}
```